A manuscript of roughly 150k words is about what the 200K-token context window of Claude Haiku 4.5 can hold. Scaling that ratio up gives the 750k or so words per 1M tokens that apply to models before Claude Opus 4.7. The ratio does not carry over to the newer way of counting, where 1M tokens is roughly 555k words or 2.5M Unicode characters. That lower figure comes from the current tokenizer, which arrived with Claude Opus 4.7.